# Design note: public and private channels in Claude Tag

Claude Tag is Claude working in Slack. The public or private status of a channel governs two separate things: what Claude can read, and who can open Claude's session on claude.ai afterward.

| | Public channel | Private channel |
|---|---|---|
| Claude's reading | Search works without membership; direct reading needs an invite | Readable only from inside the channel |
| Opening the session on claude.ai | Any workspace member | Channel members and the person who started the session |

**Reading.** Search and direct reads follow different rules in public channels, so Claude may surface findings from a channel and later say "I can't access that channel." That usually doesn't mean access changed. Running `/invite @Claude` in the public channel and asking again in a new thread allows direct reads. In a private channel, an invite lets Claude work inside the channel but doesn't make it readable from any other channel or DM, even with Claude as a member. The request has to be made in the private channel itself.

**Viewing sessions.** A session run from a channel is owned by Claude's identity, not by the requester. The second row of the table applies only to accounts in the Claude organization paired with the workspace, and among those accounts claude.ai shows a session only to people who could see the conversation in Slack. Everyone else who follows a session link, such as "open the session" in a routine's completion message, gets a not-found page instead of a permission error. A person outside the private channel needs to ask to be added to it.